**Questions and Answers: The MongoDB Atlas (Managed MCP) Plugin**

**Can this plugin connect to a MongoDB deployment that is not on Atlas?**
No. MongoDB Atlas (Managed MCP), listed in the Claude marketplace, is limited to MongoDB Atlas clusters. For a different MongoDB deployment, the listing says to install the MongoDB (Self-Managed MCP) plugin.

**What if someone wants to run the MongoDB MCP Server locally?**
That case also belongs to MongoDB (Self-Managed MCP). The managed plugin makes its connection through the Atlas Managed MCP Server.

**How many skills come with it, and what are they called?**
There are eight. One is named simply `mongodb`. Two have "query" in their names in some form: `mongodb-natural-language-querying` and `mongodb-query-optimizer`. The remaining five are `mongodb-schema-design`, `mongodb-search-and-ai`, `mongodb-connection`, `mongodb-qe-size-estimation` and `mongodb-atlas-stream-processing`.

**Which of the eight handles MongoDB Atlas Stream Processing?**
The `mongodb-atlas-stream-processing` skill manages Atlas Stream Processing (ASP) workflows.

**What does that skill handle within ASP?**
Its description lists workspace provisioning, data source/sink connections, processor lifecycle operations, debugging diagnostics, and tier sizing. A request to provision a workspace, connect a data sink, diagnose a problem, or size a tier falls within that list.

**Which account does a user sign in with?**
Users of MongoDB Atlas (Managed MCP) sign in with their Atlas account.